A Java developer building a warehouse-robot fault analyzer is unsure which fields a request to create an agent on Amazon Bedrock accepts. So far she has guessed from examples written for the Claude API and kept a list of field names in a text file.

The SDK gives her a better reference. The Claude Managed Agents resources on Amazon Bedrock (beta), which are agents, sessions and memory stores, come with parameter types of their own, and those types show each request's fields. For creating an agent, the type is `BedrockAgentCreateParams`. Its name by language:

- Java: `com.anthropic.models.beta.bedrock.agents.BedrockAgentCreateParams`
- C#: `Anthropic.Models.Beta.Bedrock.Agents.BedrockAgentCreateParams`
- Go: `anthropic.BetaBedrockAgentNewParams`

The Go name differs from the other two, so a teammate searching Go code for "CreateParams" should look for `BetaBedrockAgentNewParams`. In Java, agents are reached through `client.beta().bedrock().agents()`, and the required role field is `executionIdentity`.